# Worked example: device or host in a Claude Desktop SSH session

Priya opens an SSH remote session from Claude Desktop on her laptop, the device, to a build server, the host, where Claude Code runs. Her organization's policy sets OpenTelemetry export keys, an `otlpHeadersHelper`, `managedMcpServers` and a list of allowed plugin marketplaces. Each piece ends up on a particular machine.

**The headers helper runs on the laptop.** It executes at session start, and the remote session keeps the headers that it produced until the session ends.

**The export settings go to the build server.** Claude Desktop sends `otlpEndpoint`, `otlpProtocol`, `otlpHeaders`, `otlpResourceAttributes` and `otlpContentCapture`. Had the collector's address been `localhost` on Priya's laptop, they wouldn't have been sent. In the collector, her remote session carries the same `service.name` as her local Code sessions.

**The MCP restriction takes effect on the build server, while the managed servers are reached from the laptop.** Suppose Priya once defined an MCP server in Claude Code's own configuration on the build server. The session doesn't load it, because `managedMcpServers` arrives on the host as the Claude Code managed setting that blocks user-defined servers.

**Plugins are copied to the build server.** Claude Desktop takes them from the allowed marketplaces and brings along each plugin's `hooks` directory, subject to the limits on plugin hooks.

| Item | Where |
| - | - |
| `otlpHeadersHelper` | Runs on the device |
| Export keys | Reach the host, unless the collector is `localhost` on the device |
| Managed MCP servers | Reached from the device |
| Block on user-defined MCP servers | Applies on the host |
| Plugins from allowed marketplaces | Copied to the host |

If the build server had its own Claude Code managed settings, those would take precedence over this policy.